Code w/ Claude SF 2026, Anthropic's developer conference in San Francisco, included a fireside chat with Daniela Amodei, Co-founder and President of Anthropic, and Dario Amodei, Co-founder and CEO. Ami Vora, the CPO, moderated the conversation. Boris Cherny, the creator of Claude Code, also presented at the conference.